A curl script that lists Workload Identity Federation (WIF) federation rules through the Claude Admin API receives a single page per request and has to ask for the rest itself. The body looks like this:

```json
{
  "data": [{ "id": "fdrl_...", "name": "gha-deploy", "...": "..." }],
  "next_page": "..."
}
```

To continue, the script repeats the list request with the `page` query parameter filled in. The value for `page` is the cursor that the previous response returned in `next_page`.